Every entry in the output was supposed to contain a reply from Claude, or so the developer of a plant-care app assumed when generating 12,000 species guides. The import script crashed on an entry that had no text at all.

In the Message Batches API, each Messages request gets a result once the batch has ended, but a result comes in one of four types: `succeeded`, `errored`, `canceled`, or `expired`. A `succeeded` result means that the request was successful, and it includes the message result. The other three types cover a request that hit an error, one not yet sent to the model when the user canceled the batch, and one not yet sent when the batch's 24-hour expiration arrived.

A Python importer should read the type first:

```python
import anthropic

client = anthropic.Anthropic()
for result in client.messages.batches.results("msgbatch_01HkcTjaV5uDC8jWR4ZsDV8d"):
    if result.result.type == "succeeded":
        print(f"Success! {result.custom_id}")
```